Sam uses a Claude Code mod, an add-on that puts timer buttons above the prompt. After a stray keypress the buttons vanished, their shortcut keys stopped working, and one dim row now starts with `▸ plugin panel hidden`.

The area above the prompt where mods draw is the band, and Sam's band is collapsed. It collapses on Ctrl+X then Ctrl+A, or the keys bound in their place, and in fullscreen rendering on a click of the `[-]` on its first row. It stays collapsed until it is expanded or Claude Code is started again. During that time, no hotkey or `action` binding presses a button in it.

To expand it, Sam presses the keys that the row names, which are Ctrl+X then Ctrl+A by default. In fullscreen rendering, clicking the row works too.